A sixth-grade social studies teacher has a class that reads well below grade, and she worries that any worksheet will be either too hard to read or too easy in content. The `k12-lesson-plan-creation` skill, one of the agent skills for Claude for Teachers in the GitHub repository anthropics/k12-teacher-skills, addresses this in its output contract, `references/output.md`. That file requires student-facing text to read at the students' reading level, and the teacher may state that level separately from the grade.

She could write, "my 6th graders read at a 2nd–4th grade level." The contract reads that as grade-6 content carried in sentences a 2nd–4th grade reader can read. In practice this means short sentences, everyday words, and one instruction at a time. The content stays at grade 6 while the wording changes.